`thinking` normally has to match between a refused Claude API request and its fallback credit retry (beta). When the refused request omitted the field, the retry may send this instead:

```json
{"thinking": {"type": "disabled"}}
```

The allowance is void if the retry also leaves out a field that the fallback model rejects, which tokens from `server-side-fallback-2026-07-01` requests permit for `thinking`, `output_config.effort` and `output_config.task_budget`.